**Who issues the identity assertion for MCP auto-connect**

Either Claude or the organization's own identity provider can issue the identity assertions used in enterprise managed authorization (auto-connect) for an MCP server. The first arrangement is Claude-issued auth, written "claude", and the second is IdP-managed auth, written "sso". A non-null value does not prove that managed authorization is switched on, because it is logged for disabled settings too; null appears when no settings are left after the change. In the Claude Compliance API (`GET /v1/compliance/activities`), `mcp_server_managed_auth_updated` activities carry this value as `managed_auth_mode`.